**Q: I typed `example.com` into Allowed link URIs for my Claude directory connector and the confirmation popup still appears. Why?**

A bare hostname isn't a valid entry, so it is ignored. The **Allowed link URIs** field in a Connectors Directory listing names the destinations that an MCP App's `ui/open-link` request may open without the **Open external link** modal, and it accepts two shapes only: an HTTPS origin or a custom URI scheme.

```text
https://example.com
example-app
```

Anything else is ignored, including bare hostnames such as `example.com`, `http://` origins, and malformed values. Change your entry to `https://example.com` and update the listing. The request must also follow a real user gesture, such as a button click, for the modal to be skipped.